**`createServer()` in v2 of the MCP TypeScript SDK**

`createServer()` is the factory function at the center of a server built with v2 of the MCP TypeScript SDK (`@modelcontextprotocol/server`). It builds a fresh `McpServer`, registers every tool, resource and prompt on that instance, and returns it. Registration belongs inside the factory and never on a shared instance outside it. The developer writes the function but does not call it; the transport entry points, such as `serveStdio`, make the calls.

```typescript
import { McpServer } from "@modelcontextprotocol/server";
import { serveStdio } from "@modelcontextprotocol/server/stdio";

function createServer(): McpServer {
  const server = new McpServer({ name: "example-mcp-server", version: "1.0.0" });
  // register tools, resources and prompts on server here
  return server;
}

serveStdio(createServer);
```